**Q: Which permission lets Claude forward email through the Microsoft 365 connector? Is the send one enough?**

Forwarding needs `Mail.Send` plus a mail read permission. In the Claude for Government Microsoft 365 connector for Claude Desktop, `Mail.Send` is the Microsoft Graph write permission that lets Claude send mail, send drafts, and forward mail on the signed-in member's behalf. Forwarding and sending drafts also run pre-send checks, and those checks use a mail read permission. Any one of `Mail.Read`, `Mail.Read.Shared`, or `Mail.ReadWrite` satisfies that need.

An administrator selects these under **Access** on the **Microsoft 365** card of the Config page, where `Mail.Read` and `Mail.Read.Shared` start out selected by default. Each selected permission must also be added and approved on the Entra app registration.